**I've wired up a few Zoom apps before, but not Team Chat. Which permission scope do I need to send a message as the user?**

Use `chat_message:write`. That is the scope named by the team-chat skill of the Zoom plugin, a partner-built Claude plugin in the GitHub repository anthropics/knowledge-work-plugins, for sending a message through the Zoom Team Chat API with `POST https://api.zoom.us/v2/chat/users/me/messages`. In its "Send Your First Message" example, the skill counts incorrect scopes among the common pitfalls and tells you to use the correct ones, listing `chat_message:write`. The other pitfall it mentions concerns the payload: `to_channel`, the field that holds the channel ID, must point to a channel the authenticated user can access.